The setup-zoom-mcp skill is part of the Zoom plugin, a partner-built Claude plugin kept in Anthropic's knowledge-work-plugins repository on GitHub. Its file is `partner-built/zoom-plugin/skills/setup-zoom-mcp/SKILL.md`. The skill has two jobs, both stated in its description: deciding when Zoom MCP is the right fit, and producing a safe setup plan for Claude. The opening of its frontmatter gives the name:

```text
name: setup-zoom-mcp
```